**Q: My usual trick is two calls: one to solve the problem, a second to format the result as JSON. Is that still worth doing with Claude Sonnet 5.5?**

It works, but it is expensive. In testing on Claude Sonnet 5.5 with JSON tasks that need a few steps of reasoning, one request for the answer followed by another for the JSON scored high on both answer accuracy and JSON compliance. Cost and latency were very high, though.

The Claude API offers a single-request route: use structured outputs, which return JSON matching your schema, along with adaptive thinking. To keep accuracy up, end the system prompt with "Think the problem through before you answer." or set effort to `xhigh`.